Rhiannon works in IT at a holding company whose subsidiaries each have their own Claude organization. Her manager asks for an inventory of every one of them, and she would rather not email each subsidiary to collect names.

The Claude Compliance API answers this with a single request. A parent organization is the top-level organization that others sit beneath, and this endpoint lists the organizations under it:

```
GET /v1/compliance/organizations
```

The path takes no organization identifier, unlike the other Organizations endpoints in the Compliance API. The response type is `OrganizationListResponse`, an object holding information about an organization. Rhiannon can build her inventory from that response and then turn to the per-organization endpoints, such as the one that lists an organization's users, when her manager wants more detail on a particular subsidiary.